**A stopped helper that lingers under the prompt**

Halfway through a job, Yuki realized she had pointed a Claude Code helper at the wrong directory, so she stopped it. Its line is still sitting under the box where she types, and she wants it gone before she starts over.

The line is a row in the subagent panel, which sits below the prompt input and shows background subagents, the delegated assistants that run while the user keeps working. How a row clears depends on how the subagent ended. A successful finish removes the row immediately. When a subagent fails or the user stops it, Claude Code keeps the row for 30 seconds instead.

Yuki can let those 30 seconds pass, or she can clear the row sooner by selecting it and pressing `x`.